The 2026 FTI Consulting / Relativity General Counsel Report identified the top generative AI use cases inside legal departments. Summarization came first at 83%, contract clause identification followed at 63%, and transcription stood at 53%. Anthropic cites these three figures in the foreword of its guide "Claude for the legal industry," alongside the same report's finding that 87% of general counsel reported generative AI use within their teams.